An attendee of the StockPilot workshop without push rights to anthropics/cwc-workshops first runs `gh repo fork --clone=false` and sends their work to the fork. The work itself goes on a branch that carries the attendee's name or handle, in a commit whose message states the subagent approach and the eval score.

```bash
git checkout -b solution/<their-name-or-handle>
git add agent-decomposition/agents/starter/agent.py
git commit -m "Workshop solution: <subagent approach>, <score>%"
git push -u origin solution/<their-name-or-handle>
```

These commands make up step 3, "Commit and push", of that repository's `submit-solution` skill.